**I'd like to try a different system prompt for a single run without touching the agent that all our other sessions share. Possible?**

Yes. In Claude Managed Agents, `model`, `system` and `tools` are set on the agent object, which in the PHP SDK you create with `$client->beta->agents->create()`. When you start a session, its `agent` parameter also accepts an `agent_with_overrides` form, which replaces those settings for that session only. Your trial prompt applies to the one run, and sessions that reference the agent normally keep using what is stored on it. The same mechanism covers a different model or tool list. An override still depends on an agent that already exists, so it doesn't replace the initial create step.